**Contractor rotating off one project**

*A contractor is leaving our search project but staying on two others, each with its own Anthropic workspace. I was about to call `client.beta.organization.users.remove` in Python. Right call?*

That accessor is the wrong level: `users` manages members of the whole organization. Membership of one workspace is a separate resource in the Claude Admin API, at `/v1/organizations/workspaces/{id}/members`, where `{id}` is the workspace's ID.

The matching Python SDK accessor is `client.beta.organization.workspaces.members`, with `add`, `list`, `update` and `remove`. Use `remove` there for the search project's workspace. The `ant` CLI nests it the same way, with colons: `ant beta:organization:workspaces:members add`, `list`, `update` or `remove`. SDK support starts with the releases of August 26, 2026.